Zero under the default `anthropic` provider and one under the `gateway` provider: those are the most caching breakpoints that your model gateway may add to model calls from a self-hosted Claude Managed Agents server. A gateway that goes over the number for its provider can make some turns fail. Before restarting the servers to use the gateway, check whether it inserts `cache_control` breakpoints of its own and how many.